**Which clouds can host the EFS bucket?**

*Can I pick S3 or Google Cloud Storage freely?*

Only on Claude Platform. Enterprise Frontier Safeguards (EFS, in beta) requires customer-owned storage, a bucket in your own cloud account, and the supported provider follows from where you use Claude:

| Where you use Claude | Bucket provider |
| --- | --- |
| Claude Platform (the Claude API, set up in the Claude Console) | Amazon S3 or Google Cloud Storage |
| Claude Platform on AWS | Amazon S3 |
| Claude Models on Google Cloud (Anthropic managed) | Google Cloud Storage |

A team on Claude Platform on AWS therefore plans for an S3 bucket, while a team on Claude Models on Google Cloud (Anthropic managed) plans for Google Cloud Storage.